**How Claude reaches its saved notes during a managed session**

Claude handles persistent notes in a Claude Managed Agents session the same way it handles other files: it reads and writes them with its standard file tools. That works because attaching a memory store (a public beta feature for text files that outlast a session) exposes the store as a directory in the agent's environment. The path follows the pattern `/mnt/memory/{store-name}`. A shopping agent saving what it learned about a customer might write to `/mnt/memory/shopper-preferences/preferences.md`, and the file remains in the store for that customer's next visit.